# Design note: hooks and permission rules in Claude Code 2.1.345 and 2.1.346

This note lists what a team should account for when it designs permissions and hooks for Claude Code. Hooks run at set points in a session, and many of them run scripts that you write.

**Hook input.** Claude Code 2.1.345 (December 10, 2026) extended what tool, permission and Stop hooks receive with two fields: `model` and `context_window.context_window_size`. A hook of those kinds can read which model is in use and how large its context window is.

**Edits to hook scripts.** In 2.1.346 (December 11, 2026), auto mode was changed to check Claude's edits to scripts that your `PreToolUse` and `PermissionRequest` hooks run. If you ask Claude to revise such a script while in auto mode, expect that edit to be checked.

**New tools in VS Code.** Version 2.1.345 gave Claude tools in VS Code to see your recent terminal commands along with their output, and to list your open tabs. Permission rules apply to each tool: a rule can make it ask, or can turn it off. Include these tools when you review your rules for VS Code users.

**Web fetches.** A policy may have a rule that makes Claude ask about sites in general while a short list is allowed. For that arrangement, 2.1.345 added `permissions.webFetchAllowRulesSkipAsk`, which belongs in managed settings. With it, Claude fetches the allowed sites with no prompt, even though the rule makes it ask about all the rest.